**Checking a message's token count before sending it to Claude**

*My prompts vary wildly in length. Do I have to send one to Claude to learn how many tokens it uses?*

No, you can count first. The Claude API offers the Token Counting API, which counts the tokens in a message before you send it. Call it here:

```
POST /v1/messages/count_tokens
```

Its purpose is to help you manage costs and rate limits. If your application builds prompts from long user input, for instance, it can ask the Token Counting API for the count and then decide whether to send the message on to Claude through the Messages API at `POST /v1/messages`.